`claude_project_id` links a remote session in the Compliance API (Claude Enterprise only) to the claude.ai project it belongs to. The ID starts with `claude_proj_`, as in `claude_proj_01KGp4eZNug9ri4kE35RSppq`, or with `chan_` for the new projects experience. In the remote session list, the value is `null` for a session that is not in a project. It can also be `null` when a project in the new projects experience has been deleted and the session remains.